A solo developer has a kiosk app for hotel front desks that opens Zoom video calls, and she is writing what happens when staff close the window. She needs to know where teardown belongs and in what order.

The Zoom plugin's review of the Zoom Video SDK Windows samples found that all of them correctly implemented resource cleanup in their form or window closing handlers. The WinForms sample did it in `OnFormClosing` and the WPF sample in `OnClosed`, each calling `LeaveSession` and `Cleanup`. For the order, the guide's production checklist is explicit: "Cleanup: LeaveSession before Cleanup on app close". The app leaves the Zoom session first and releases the SDK resources second.